The search-strategy skill of Anthropic's enterprise-search plugin sets different priorities for different types of question. A Decision query prioritizes conversations in chat and email and looks for conclusion signals. A Status query puts recent activity, task trackers and status updates first. For a Document query, the skill prioritizes Drive, the wiki and shared docs. A Factual query, such as a question about company policy, starts with the wiki and official docs and then turns to confirmatory conversations.